Trust "has to be built in at the foundational layer, not added after the fact." The argument for this runs as follows: organizations recognize AI's generational potential and will use it one way or another, and customers who are offered no trusted path will make their own, where mistakes can bring real security, privacy, and compliance risks. Salesforce's Meir Amiel laid out this reasoning when Anthropic asked him why safeguards should be prioritized right now, in an interview published December 18, 2026.